**I'm new to this. Does the Hive plugin for Claude include anything for campaigns, or for replying and reacting to posts?**

It lists tools for both. The Hive plugin connects Claude to a Hive workspace, and its page in the Claude marketplace names three campaign column tools: `addCampaignCrmColumn`, `addCampaignDeckColumn` and `addCampaignResearchColumn`. Their names refer to CRM (customer relationship management), deck and research columns respectively.

For comments and reactions, the page also names three tools. `addCreatorComment` is the comment tool, while `addPostReaction` and `addPostCommentReaction` are the reaction tools, one named for a post and the other for a comment on a post. Comments and CRM records are also among the items that the listing says Claude can find and update.